"We have a routing for this part, so why wasn't it used?" a shop owner asks while reading a draft cost sheet. The quote-build skill of the Claude for Manufacturing plugin puts the answer in the Rung column of its internal sheet.

That column gives the operation's rung, 1–4, on the hours ladder. Rung 1 is a routing, rung 2 is closed-job actuals, rung 3 is geometry-derived hours, and rung 4 rests on stated assumptions. Where a higher rung was refused, the column also says *why not higher*. The reasons include a superseded routing, actuals flagged `probable_standard`, and an unconfirmed model.

In the owner's case the routing belonged to an earlier revision. The skill treats a routing for another revision as superseded, shows it as *"Rev 1 routing — superseded, not used"*, and never prices from it at any rung.